Some experimental features and new model capabilities on Claude Platform can be used ahead of their arrival in the standard API. The mechanism that opens this early access is the beta header. Limiting the hosts that an agent's `web_search` and `web_fetch` tools reach in Managed Agents is one such beta case, and the header it depends on is `managed-agents-2026-04-01`.